Consider a message with the ID `sevt_01abc...` on a Claude Managed Agents stream that has live previews turned on. The client first sees that value in the `event` object of `event_start` and opens an empty entry for it. Each following `event_delta` repeats it in `event_id`, telling the client to append `delta.content.text` under `(event_id, delta.index)`. Finally the buffered `agent.message` arrives with `sevt_01abc...` as its `id`, and the client matches it to the entry. No comparison of text is needed, because the link is that one shared event `id`.